**Policy review triggers**

Policy review triggers are events that prompt an interim update to an AI usage policy, outside its annual review. Claude Academy's "Generate an AI policy" use case recommends that a nonprofit add four of them to the policy it drafts with Claude:

- when the organization adopts new AI tools
- after policy violations
- when regulations change
- based on sector guidance

The triggers supplement the annual review schedule that the draft already includes; they do not replace it.